**Worked example: following one mention through the Slack bridge's code**

Suppose a user types an `@mention` of the agent in a Slack channel that is served by the Slack × Claude Managed Agents quickstart from the anthropics/claude-quickstarts repository. A Managed Agent is an agent that Anthropic runs with server-side sessions. The message passes through four source files.

1. **`src/main.ts`** holds the Bun server and its routes. The mention arrives on the `/slack/events` route.
2. **`src/slack-events.ts`** verifies the Slack signature and performs a fire-and-forget kickoff, meaning that it starts the work without waiting for the agent's answer. The same file handles `url_verification`.
3. **`src/agent.ts`** calls `sessions.create` and sends a `user.message` with routing metadata. The `/slack/events` route returns 204, and Claude runs to idle on Anthropic infrastructure.
4. **`src/managed-agents-webhook.ts`** takes over when the `session.status_idled` event reaches `/managed-agents/webhook`. It processes the incoming webhook with `beta.webhooks.unwrap` and filters by metadata. On this leg the bridge calls `sessions.retrieve`, reads the session metadata and posts the answer with Slack's `chat.postMessage`.

The user sees the reply in-thread. Two distinct inbound requests produced it: one from Slack to `/slack/events`, which started the session, and a later webhook to `/managed-agents/webhook`, which reported that the session had gone idle.

When a step in this chain misbehaves, the file to open is `skill.md`. It holds the quickstart's debugging guidance along with its mental model, gotchas and setup checklist.